If a Claude Cowork draft should follow a particular structure and voice, placing a piece you like in the working folder gives Claude something to match. If the right angle is unclear, the words "draft three versions with different angles" in the prompt yield a set to choose from, and the strongest lines of each can be combined. These two habits are known as adding an example to match and asking for options.